`webhook-timestamp` is the clock for a delivery attempt in Claude Managed Agents webhooks. Anthropic includes this HTTP header, alongside `webhook-id` and `webhook-signature`, on every POST to a registered endpoint. It should not be mixed up with `created_at` in the JSON payload, which marks when the event occurred and says nothing about when the attempt was made. A Python Flask route reads the header from the request:

```python
attempted_at = request.headers["webhook-timestamp"]
```